**The remedy shared by both tool patterns**

`tool_schema_changed` (an edited tool definition) and `tool_set_changed` (a plain tool added or removed) are the Claude API's tool-related breaks in preserved thinking, and each invalidates `thinking` blocks minted earlier on models like Claude Fable 5.1. A harness prevents them with two habits. It keeps each tool's text frozen for as long as the conversation lasts, and when a tool must come or go, it adds or withdraws that tool by reference.